**Which computer tools return a value, and which return nothing**

Observations come back with data and actions need none. In a desktop driver built on the Anthropic TypeScript SDK's beta computer toolset, an image of the screen is returned as `{ data: <base64 PNG>, mediaType: "image/png" }` by `screenshot`, and the pointer's location as `{ x, y }` by `cursor_position`. A click or key press can resolve to `void`, and for `left_click` the confirmation Claude sees is "Clicked."

```typescript
protected override async cursor_position(
  ctx: BetaToolsetCallContext,
  input: BetaComputerCursorPositionInput
): Promise<BetaComputerCursorPositionResult> {
  const { x, y } = await this.display.cursor(); // your own wrapper
  return { x, y };
}
```

Declare each one as a `protected override async` method of your `BetaAbstractComputerToolset20260801` subclass, never as an arrow-function field.